**OIDC/WIF configuration and authentication errors on cloud providers**

OIDC and Workload Identity Federation (WIF) let a Claude Code job in GitLab CI/CD (beta) authenticate to a cloud provider without long-lived keys. When a job on Amazon Bedrock or Google Cloud's Agent Platform hits authentication errors, verify the OIDC/WIF configuration along with role impersonation and secret names. Also confirm region and model availability. `ANTHROPIC_API_KEY` is not used with either provider, so it is not part of this check.